**Tools needed to build MCP tunnel images for TLS interception?**

*Claude Enterprise MCP tunnel. Our forward proxy intercepts TLS. I have to build images for that. Checklist?*

Five items are required when you build MCP tunnel images for a TLS-intercepting forward proxy:

1. Docker.
2. cosign, version 3 or later.
3. A container registry.
4. A decision on which certificate option the tunnel install uses.
5. The root certificate authority (CA) certificate of the forward proxy, specifically the copy that your network team holds.

This list applies only if you build images for TLS interception. Check the cosign version before you start, since releases earlier than 3 don't meet the requirement.